**The two log calls in `execute_and_log`**

`execute_and_log` surrounds each command from the Claude API bash tool (`bash_20250124`) with two Python log calls. Here `session` is the application's persistent bash session, and `execute_command` runs a command in it and returns the output.

```python
import logging

logging.basicConfig(level=logging.INFO, format="%(asctime)s %(message)s")


def execute_and_log(session, command):
    logging.info("command=%r", command)
    output = session.execute_command(command)
    logging.info("output=%r", output[:200])
    return output
```

The first call fires before execution, so a command that hangs or breaks the session is still on record. The second stores the first 200 characters of output. Route every command through this one wrapper.